**Q: I'm getting a new work laptop. If I just sign in to Claude Desktop there, will my chats and projects show up?**

Not with Claude Desktop on third-party (3P), which keeps your conversations and settings on the device. Chats, tasks, projects and other data reach a new device in one of two ways. You can export them to a zip file and import that file, once an administrator has turned on both settings, or an administrator can copy your data folders. A copy moves more data. Both ways need the same platform (macOS, Windows or Linux) on both devices. Ask your administrator which way your organization uses. The data stays on the old laptop until it is removed, so keep that laptop until you finish the move.